**What pre-built Agent Skills add to Claude**

"Pre-built Agent Skills" is the name for ready-made packages of specialized expertise that Anthropic supplies through the Claude API. They extend Claude's capabilities for tasks such as creating documents, analyzing data and processing files. A typical use is generating a PowerPoint presentation: the API request makes the PowerPoint Skill available, asks for the slides, and the generated file is accessed afterward. Skills require the code execution tool to be enabled in the request, along with a model that supports that tool, such as `claude-opus-5-6`.